A `registry.yaml` entry in the Claude Cookbooks repository (anthropics/claude-cookbooks) describes one notebook and has six required fields: `title`, `description`, `path`, `authors`, `date` and `categories`. The `path` is the notebook's path relative to the repository root, and `authors` is a list of GitHub usernames. The `add-registry` command shows this example format:

```yaml
- title: Example Notebook Title
  description: Brief description of what this notebook covers and teaches users.
  path: category/notebook_name.ipynb
  authors:
  - github-username
  date: 'YYYY-MM-DD'
  categories:
  - Category Name
```